`reason` is the one body parameter of Rotate Tunnel Token (`POST /v1/tunnels/{tunnel_id}/rotate_token`), the Claude API endpoint that rotates a tunnel's connector token. It is optional, takes a string or null, and has a maximum length of 1024. The value is free text explaining the rotation, and it is recorded for audit. An empty body, `{}`, is valid too. The Tunnels API is in research preview, requires the `anthropic-beta: mcp-tunnels-2026-06-22` header, and may change without a deprecation period.

```json
{"reason": "Scheduled rotation"}
```